Claude Console holds API keys and developer access. For a company that deploys Claude Enterprise, it runs as a separate organization with its own admin model. Administrators manage API access in Claude Console because the other two administration places, Claude Enterprise Organization settings and the company's identity provider, do not govern it. Console is one of the three places from which Claude Enterprise is administered.